Before an update reaches his department, Kenji needs to know which intermediate machines the developers' SSH connections pass through. Claude Desktop 3.1623.0 or later checks such jump hosts against `sshHostAllowlist`, its list of allowed SSH hosts. He opens a terminal on a user's device:

```bash
ssh -G build01
```

1. In the output for that target host, he looks for a `proxyjump` line, or a `proxycommand` line written as `ssh -W %h:%p <host>`.
2. He runs `ssh -G` with each jump host on that line, without any `:port`, and notes the `hostname` printed.
3. If the first jump host's output has either kind of line, he repeats step 2 for it, ignoring such lines for later jump hosts.
4. He adds each hostname, or a covering wildcard, to the allowlist that applies on the device.
5. Users quit and reopen Claude Desktop.

He lists only hosts where users may also run sessions.